`allowModsToWriteUserSettings` is an administrator option of Claude Code's `sec-default` security mod. It lets any mod a person has, including one the model wrote into dev-mods, write the user settings file by `$.fs.write` or its own Write or Edit. That file is `settings.json` or `cowork_settings.json` in the config folder as first read, or the file it links to. `keybindings.json` in that folder opens the same way. Nothing else is lifted: project and local files, a process, command or script that names a settings file, and a write while the model's call on one is not allowed all stay as without it.

```json
{
  "pluginConfigs": {
    "cc-plugin-sec-default@builtin": {
      "options": { "allowModsToWriteUserSettings": true }
    }
  }
}
```